Halfway through a task, Hannah's event budget vanished from her redirected Documents folder. She had asked Claude Desktop on third-party (3P) on Windows to rename it, and the folder is one that Windows keeps available offline through Offline Files. In such folders, a shell command that renames or saves a file can delete it from both the computer and the file server.

The contents may still be there. Hannah should look in the same folder for a new file with an unfamiliar name. If none shows, she turns on **Hidden items** under **View** in File Explorer and checks again. That file can hold the missing file's latest contents, and she can copy it to the original name. For later tasks, she should work in a folder on the `C:` drive and copy results to the network folder herself.